An operations engineer is asked to provision machines for a program that will join Zoom meetings and transcribe them. The developer who wrote the prototype works on a Mac, another teammate prefers Windows, and she needs to pick an operating system.

The meeting-bots guide in the partner-built Zoom plugin (anthropics/knowledge-work-plugins) recommends Linux. Its stated reason is that Linux is headless and server-side, which matches what a meeting bot is: a headless application that joins Zoom meetings as a participant. The guide's architecture and its skill list assume the same choice, showing a Linux bot and pointing to the meeting-sdk/linux skill for joining, raw recording and raw media access.

Windows and macOS are both marked "Possible but not typical." Neither is ruled out, but Linux servers are the choice that follows the guide's recommendation.